**Zoom App opens to an empty panel. No error anywhere. What's wrong?**

Check the domain allow list first. Per the zoom-apps-sdk skill in the partner-built Zoom plugin (in Anthropic's knowledge-work-plugins repository), a Zoom App will not load in Zoom until its domain is whitelisted, and the symptom of a missing entry is exactly a blank panel with no error message.

To add the domain, go to Zoom Marketplace, open your app and select its **Feature** tab. Under **Zoom App**, find **Add Allow List** and enter the domain. For production that is your own domain, such as `yourdomain.com`. During development it is the ngrok tunnel domain, such as `xxxxx.ngrok.io`.